**Which PHP SDK release gave `RequestOptions` a middleware method? And is that the same one with the trace health field?**

Yes, both arrived together. Version 1.20.0 of the Anthropic PHP SDK (anthropic-sdk-php), dated 2026-12-10, added `withMiddleware()` to the client's `RequestOptions`. The same release added `delivery_health.traces` to telemetry destinations, which were a beta resource at that point. If your code calls `withMiddleware()` on `RequestOptions` or reads `delivery_health.traces` from a beta telemetry destination, 1.20.0 is the earliest version of the PHP library that includes them.